**Why reading only the last content block can miss the answer**

Code that takes just the final block of a Claude response risks dropping the answer. One turn from a thinking model may hold several pieces of text, and the answer can be in an earlier piece. The Claude Cookbook's zoom tool notebook guards against this in its Python Messages API loop by keeping every piece from the final turn, in order, separated by newlines. The expression walks `response.content`, skips other block types, and joins `block.text` from each block whose type is `"text"`:

```python
answer = "\n".join(block.text for block in response.content if block.type == "text")
```